A list of workspaces, a chosen cloud account and region for a Google Cloud Storage bucket, and three kinds of people (a cloud admin, an Organization Admin and reviewers) should all be settled before anyone changes a setting. Those are the inputs to setting up Enterprise Frontier Safeguards, a beta feature on Claude Models on Google Cloud (Anthropic managed). Deciding them early matters because certain choices in that setup are permanent once made.